**Decision guide: which meeting variables does a Zoom Meeting SDK flow need?**

The Meeting SDK environment-variables reference in the Zoom plugin (a partner-built Claude plugin in Anthropic's knowledge-work-plugins repository) marks four of its `.env` keys as needed only in certain circumstances. These questions sort them out.

**Which meeting is being joined or started?** That is the job of `ZOOM_MEETING_NUMBER`, whose requirement is listed as "Per flow". Look for the number in the Zoom meeting invite, in the Zoom web portal or through the Meetings API.

**Is a passcode involved?** The meeting passcode belongs in `ZOOM_MEETING_PASSWORD`. The reference labels this key "Conditional" and points to two origins for its value, the meeting invite details and the Meetings API.

**Should the signature be for an attendee or a host?** The signature role is held in `ZOOM_ROLE`, which is also "Conditional". Use `0` for an attendee and `1` for a host. There is nothing to look up here, because your own app logic sets the value.

**Is this a host flow?** If it is, `ZOOM_ZAK` applies. It is the host authorization token for start flows, and you generate it via the Zoom REST API user token endpoint. Its requirement reads "Host flows only", so a flow in which someone joins as an attendee does not call for it.

Side by side, an attendee case pairs role `0` with no `ZOOM_ZAK`, while a host starting a meeting corresponds to role `1` and needs the token.